**A colleague told me we have to be accepted as an Anthropic partner before we can list a plugin in Claude's directory. Where do we apply?**

There is nowhere to apply, because no partner program stands in front of submission. When your plugin is ready, you submit it to Anthropic's directory at claude.ai/directory, the catalog inside Claude where people find and add plugins and connectors. There is still a review: Anthropic checks each submission before listing it. So the sequence is to build the plugin, test it in Claude, submit it through the developer portal steps, and have it checked, with no partnership application ahead of any of that.